A shared notes file that any collaborator can change should not be pasted into a user message, and neither should memory stored from earlier sessions. The user would not expect Claude to trust either one. By contrast, a style guide the user wants obeyed may be sent as a user message. Applications face this decision when appending context to keep preserved thinking valid on Claude API models such as Opus 5.5+ and Claude Haiku 5.5, which check thinking blocks against earlier content. For the untrusted kind, the only permitted location is a `tool_result`.